**Must I dig into the JSON body to react to a specific Claude API error code, or do the SDKs do it for me?**

In Python, TypeScript, and C#, you can catch a class. An error code names one specific cause of an error, and each code has its own class. For the monthly spend cap, these are:

- Python: `anthropic.EnforcedSpendLimitReachedError`
- TypeScript: `Anthropic.EnforcedSpendLimitReachedError`
- C#: `Anthropic.Models.AnthropicEnforcedSpendLimitReachedException`

Note the C# namespace: it is `Anthropic.Models`, not `Anthropic.Exceptions`, where the per-status classes are.

The general 429 classes, `RateLimitError` and `AnthropicRateLimitException`, also catch these subclasses. List the narrower class first. With `call_claude` as your own Python function:

```python
try:
    call_claude()
except anthropic.EnforcedSpendLimitReachedError:
    ...  # spend cap reached
except anthropic.RateLimitError:
    ...  # any other 429
```